`/sp-stockout-check` is a slash command included in the Amazon Selling Partner plugin, the beta Claude marketplace plugin that connects Amazon Seller Central to Claude. As the plugin's page describes it, the command checks a seller's FBA inventory for stockout risk and offers restock or price options. Those options are subject to the seller's approval.